# Where to cancel a Claude Pro, Max, or Ultra plan: a decision guide

A Claude Pro, Max, or Ultra subscription can be cancelled at any time, and the place to do it is the platform where you signed up. Find the case below that matches how you subscribed.

**You signed up on claude.ai or in Claude Desktop (Mac, Windows, or Linux).** Log in through a web browser or open the desktop app. Click your initials or name in the lower left corner, choose "Settings," go to Settings > Billing (claude.ai/settings/billing), and click "Cancel."

**You subscribed in Claude for iOS.** The subscription and its payment are handled directly on your iOS device. In the app, open the side menu and tap the gear or your initials at the bottom. Tap "Billing," choose "Manage subscription," and follow the cancellation prompts.

**You subscribed in Claude for Android.** Your Android device handles both the subscription and the payment, so cancel from Claude for Android.

**You subscribed in a mobile app and have since removed it.** The app store gives you another route. For iOS, follow Apple's App Store article "If you want to cancel a subscription from Apple" (support.apple.com/en-us/118428). For Android, follow the Play Store article "Cancel, pause, or change a subscription on Google Play."

The deciding question is where the plan was bought, which may differ from where you use Claude today. Someone who subscribed to Pro in Claude for iOS and now works mostly in Claude Desktop still cancels through iOS.